Four model-written reports sit in one long string in Amara's notebook. The data scientist has been typing dashed lines between them, and she still loses track of which filing produced which table.

The Claude Cookbook recipe "Using Haiku as a sub-agent" labels each report with an XML tag. Every Claude Haiku 5.5 sub-agent, meaning one Claude API call per PDF, yields a pair of report text and PDF path. The Python code takes the quarter from the file name:

```python
extracted_info = ""
for info in extracted_info_list:
    extracted_info += (
        '<info quarter="' + info[1].split("/")[-1].split("_")[1] + '">' + info[0] + "</info>\n"
    )
```

A file named `FY23_Q4_Consolidated_Financial_Statements.pdf` gives `Q4`. The combined text then reads `<info quarter="Q4">…</info>` followed by `<info quarter="Q3">…</info>`, so it shows which quarter's PDF each extraction came from. Amara's files need the same underscore naming for this split to work.